**Self-test: monitoring access to your EFS bucket and key**

These exercises concern Enterprise Frontier Safeguards (EFS), in beta on Claude Platform. An EFS workspace stores data in a bucket that the customer owns and can optionally use a customer-managed key, meaning a key created in the customer's own key management service and registered with Anthropic.

**1.** Where does an organization look to learn who reaches its Amazon S3 bucket and its key?

**2.** The bucket sits in a region other than `us-east-2`. In which region should you open AWS CloudTrail?

**3.** A workspace handled 4,000 requests, and the key's audit log holds far fewer calls from Anthropic. Is something broken?

**4.** Which CloudTrail fields identify Anthropic as the caller of the key?

**5.** An entry matches neither your team nor the expected Anthropic identity. What next?

**Answers**

1. In its own logs: AWS CloudTrail for the bucket, and the key's audit log for the key.
2. Open **Event history** in `us-east-2`. The bucket's own region doesn't change this.
3. The count alone doesn't show a fault. After the key takes effect, Anthropic's calls appear in the log, but there isn't one per request. On a workspace already serving traffic, taking effect can need up to a day after saving.
4. `userIdentity.accountId` is `915198916910`, and `userIdentity.principalId` ends in `:anthropic-cmek`. For any key service, the setup page for that service names the identity, and all calls from outside your team should come from it.
5. Contact your Anthropic account team about the unexpected caller.